Ineligible customers who already use covered Claude models on Microsoft Foundry, Amazon Bedrock, or Claude Models on Google Cloud (Google managed) need their traffic moved before your company accepts the Platform Zero Data Retention terms. If acceptance has already happened, make the move immediately. The exception is a model with a later date from Anthropic, where that date serves as the deadline for that model's traffic. The timing matters because, at any point after acceptance, an entire subscription, account, or project can come under zero data retention (ZDR).